`unwrap`, found on `$client->beta->webhooks` in the Claude PHP SDK, has two possible outcomes for a Managed Agents webhook: it returns the typed event, or it throws `Anthropic\Core\Exceptions\WebhookException`. The beta method receives the raw request body from `file_get_contents('php://input')` and the headers from `getallheaders()`, then checks the signature against `ANTHROPIC_WEBHOOK_SIGNING_KEY`.

```php
$event = $client->beta->webhooks->unwrap(
    file_get_contents('php://input'),
    getallheaders(),
);
```